One very long line at the top of a file is awkward to read and review, and that is what Ingrid has. She maintains her team's data-cleaning skill, and its two-sentence summary scrolls far off the edge of her editor.

The frontmatter of an Agent Skill's `SKILL.md` is YAML, and a multi-line `description` can be written with YAML's `>` block syntax. Ingrid puts `>` after the key and indents the text on the lines beneath it:

```yaml
description: >
  Analyze CSV and tabular data files — compute summary statistics,
  add derived columns, generate charts, and clean messy data. Use this
  skill when the user has a CSV, TSV, or Excel file and wants to
  explore, transform, or visualize the data, even if they don't
  explicitly mention "CSV" or "analysis."
```

The description still has to stay under the 1024-character limit set by the Agent Skills specification, so she checks the count afterward.